**Zero cache hits. Which request fields should I diff first?**

*Claude API with tools and prompt caching.*

Compare three settings between consecutive requests, since variation in them is the likely reason every request misses:

- `tool_choice`
- the thinking configuration
- `output_config.effort`

The remedies aren't the same for all three. `tool_choice` gives you two options: keep it stable, or place the `cache_control` breakpoint before the point where the variation occurs. The thinking configuration and the effort level should simply be held constant for the whole life of the cached conversation. If your diff shows either of those changing from turn to turn, choose one value at the start of the conversation and reuse it.